**Q: New here. People keep telling me to "run an eval" before choosing a Claude model. What is that, concretely? Can I have one model generate the answer key?**

An eval for choosing a Claude model is a set of cases that you run every candidate model on. Each case has two parts: one input that your prompt will see, and the answer you expect back. The answer key comes from a person, who writes each expected answer from the input before any model runs. Every run then gets a score for how many cases the model got right. In Claude Academy's example of Meridian, a fictional engineering consultancy, the cases are one month's 50 project reports, each paired with the project ID, schedule status, and top risk expected from it.